That most jurisdictions recognize an implied warranty of habitability, requiring landlords to maintain conditions fit for human occupation, is offered to clinic students only as an unverified starting point. The same caution covers the statement that breach may give rise to rent withholding, repair-and-deduct, or rent abatement. A `[VERIFY: ...]` flag sends the student to confirm the state's specific elements and remedies. This is the sample framework in the `memo` skill of Anthropic's legal-clinic plugin, which allows such a framework only where confidence in the general rule is high and requires the unverified marking.